**I'm new to Claude Approvals. Is there a dry run I can start with, and is it free?**

There is a trial setting, but it isn't free. Start your policy in observe mode by setting `mode: observe` in `.claude/approvals.yml`, the policy file in your GitHub repository. In that mode, the **Claude Approvals** check on each evaluated pull request shows what your policy would decide, and a title starting with **(observe mode)** means that the policy wasn't enforced when the check ran.

Reviews and classifier runs are still billed in observe mode, by tokens, against your organization's usage credits. Automatic Code Reviews can also stop in this mode unless a rule for the changed files names `claude/code_review`. Approvals is in public beta on Team and Enterprise plans.